**I've been copying method names from an older Zoom Contact Center iOS project. SDK names like that stay the same between versions, right?**

Not reliably. The Contact Center iOS preflight runbook in the partner-built Zoom plugin (anthropics/knowledge-work-plugins) warns that SDK and API names can drift by version. Its advice covers two moments. Before a release, validate the names you use against the current docs or the raw docs, such as `raw-docs/developers.zoom.us/docs/contact-center/ios/` in the repo. Before an upgrade, re-check the release notes for methods that were renamed or deprecated. Names from an older project may still be current, but the runbook has you confirm that rather than assume it.